**We run NetSuite for the ledger, keep backup in Google Drive, and build models in Excel. Which Claude Cowork connector does what for finance work?**

Each of those systems has a connector in Claude Cowork, set up under Customize → Connectors:

- **NetSuite** pulls GL (general ledger) detail, AP (accounts payable) aging and trial balances directly from the system of record.
- **Google Drive** reads and writes spreadsheets, generates slides and pulls supporting docs from Drive.
- **Microsoft 365** builds and edits Excel models with working formulas, and drafts Word memos and PowerPoint decks.

For your setup, NetSuite supplies the ledger data, Google Drive supplies the backup documents, and Microsoft 365 covers the Excel models. You control permissions and access.